A teacher who codes on the side has built a quiz panel for her MCP server. When Claude calls the tool, an empty box appears in the chat and nothing renders inside it. Her HTML loads the widget library from a public CDN.

That import is the cause named in the `apps-sdk-messages.md` reference of the `build-mcp-app` skill (mcp-server-dev plugin, anthropics/claude-plugins-official). An MCP app widget lives in an iframe with a `sandbox` attribute and a restrictive Content-Security-Policy. A CDN `import` of ext-apps, the `@modelcontextprotocol/ext-apps` package that supplies the browser-side `App` class, is blocked because it makes transitive SDK fetches. The symptom is a blank rectangle. The fix is to inline the `ext-apps/app-with-deps` bundle in the widget instead of importing it from the CDN. The same skill's `iframe-sandbox.md` reference shows the bundle-inlining pattern.